**Q: ZDR or HIPAA on Claude Models on Google Cloud (Anthropic managed): possible?**

Both are offered. Zero data retention (ZDR) on Claude Models on Google Cloud (Anthropic managed) is available on request, so you have to ask for it. ZDR means that customer prompts and responses are not stored at rest once the API response has been returned, except where needed to comply with law or combat misuse.

HIPAA readiness is available on that platform too, subject to the requirements documented for it. Under HIPAA readiness, data can be retained with safeguards that protect PHI (protected health information). The two arrangements cover different sets of features, so check each feature you plan to use against the arrangement you pick.